# Review: a managed settings change for a Linux SSH host

**Change under review.** A setup guide for Claude Desktop on third-party (3P) asks for an environment variable in Claude Code managed settings, the administrator policy for Claude Code, on an SSH host that runs Linux. The author proposes to create `/etc/claude-code/managed-settings.json` from this template:

```json
{
  "parentSettingsBehavior": "merge",
  "env": {
    "HTTPS_PROXY": "http://proxy.example.com:8080"
  }
}
```

**Path: correct.** `/etc/claude-code/managed-settings.json` is the location for Linux, and Windows Subsystem for Linux (WSL) distributions use the same one.

**Template use: right only for first settings.** This example is the starting point for a machine that has never had managed settings. An environment variable goes in place of the `HTTPS_PROXY` line, and a key goes in place of the `env` block.

**Blocking issue: the host is not new to managed settings.** The author saw no `managed-settings.json` and assumed that there was no policy. The host has files in `/etc/claude-code/managed-settings.d`, and files in that folder count as managed settings. Add the variable to the existing settings and drop the `"merge"` line from the change. On a machine that already had managed settings, `parentSettingsBehavior` stays as it is, whether set or unset, because changing it changes how the Claude Code and Claude Desktop policies combine.

**Rollout: add a test step.** Deploy to a test machine first and start a new Code session there. Watch for a message that begins `Your organization's policy isn't fully applied`, and if it appears, look into the policy status on the remote host. A session with no message doesn't prove success, because Claude Code can still leave out part of the policy.